**Allowlisting Claude Code traffic in `robots.txt`**

A site operator who wants to recognize requests from Claude Code, or to allowlist them via `robots.txt`, needs an identifier to match. Claude Code 2.1.83 provided one on March 25, 2026, through an improvement to its `WebFetch` tool. From that version, `WebFetch` identified itself to sites as `Claude-User`.